**I'm new to this. How do I get past the first 100 messages of a local session in the Claude Compliance API, and can I decode the token to jump ahead?**

Three query parameters on the local session messages endpoint control paging. `limit` sets the maximum results per page: default 100, minimum 1, maximum 1000. `order` is `asc` (oldest first, the default) or `desc`. `page` takes the token from the previous response's `next_page` field:

```
GET /v1/compliance/apps/sessions/local/{local_session_id}/messages?limit=1000&page={next_page}
```

Don't decode the token. Treat it as an opaque string and send it back without parsing or interpreting it, because its format may change without notice.